Tres Finance ERP rules work as five layers, according to the `tres-erp-rule-suggestions` skill in the TRES Finance plugin for Claude Code. The default layer is a catch-all fallback for all account fields. The inventory layer holds per-asset or per-wallet rules that set `inventory_account`. The behavioral layer consists of tag rules that set income and expense accounts by transaction type. The fee/gain-loss layer sets fee, gain and loss accounts. The override layer contains narrow rules for specific combinations and edge cases.